Julien, a front-end designer, returns from leave and types the login command he used for publishing his component library from the terminal. The command no longer exists, and he wants to know where his published work will go now.

Standalone Claude Design has closed, and Claude Code 2.1.349 adjusted its design commands for that reason. Three commands were removed: `/design-login`, `/design consent` and `/design revoke`. The one Julien typed was `/design-login`. The publishing command survived with a narrower destination:

```
/design-sync
```

As of 2.1.349, `/design-sync` publishes only to Design System artifacts. Julien can keep running it for his component library, with a Design System artifact as the target, and he should delete the three removed commands from his team's onboarding notes.